**Security is the top concern for our deployment, and Anthropic's managed programmatic tool calling doesn't fit our requirements. Must we give up on having Claude call tools from code?**

No. Programmatic tool calling is a general pattern, and you can implement it on your own infrastructure. The option for your situation is called self-managed sandboxed execution. You give Claude a code execution tool and describe the functions available to it. When Claude calls that tool with code, you run the code in a sandboxed container that you operate, under security restrictions such as no network egress.

Expect real engineering effort, because this approach is complex to build and maintain. If your tools depend on external resources, you also need a protocol for running those tool calls outside the sandbox.